A progress number typed by hand can fall out of step with the list it describes. To prevent that, Anthropic's small-business plugin has its skills derive the count from the checklist items whenever a page shows a close process or an onboarding step list. The rule reads: "Count derives from the items, never hand-typed, so it can't drift out of sync." It belongs to the component called "checklist with progress", which the knowledge-work-plugins repository defines in the plugin's shared style file, `small-business/shared/artifact-style.md`.